**Q: My test code isn't written in Playwright. I'm assuming that if I ask Claude for a TestDino audit anyway, it's meant to turn that down and suggest something else. Have I got that right?**

Yes. The `testdino-audit` skill in the TestDino plugin covers this exact case, where the user names TestDino but the target is not Playwright code. It gives Claude two instructions. First, explain that the TestDino audit flow is for Playwright automated tests. Second, offer a normal review instead. Naming TestDino therefore does not trigger the audit tools on the TestDino MCP server by itself, since the target also has to be Playwright code. Your non-Playwright code can still be looked at, but as a normal review outside the TestDino audit flow.